`behavesAs`, which names the Claude model behind an `inferenceModels` entry in Claude Desktop on 3P, is ignored by Claude Code when the entry's `name` already contains a Claude model name with its version. For `acme-claude-sonnet-4`, Claude Code uses the model found in the name, so `behavesAs` should name that same model:

```json
[{"name": "acme-claude-sonnet-4", "behavesAs": "claude-sonnet-4"}]
```

If the ID really serves a different model, rename it so that it contains no version.